Anthropic's Investment Banking Plugin, part of the anthropics/financial-services repository, lists its features in three groups. Deal Materials covers CIMs (Confidential Information Memorandums), teasers, process letters, and buyer lists. Presentations covers strip profiles, which are company profiles for pitch books, along with pitch decks that use branded templates. Transaction Support covers merger models, deal tracking, and data packs.